**Agent Skills, MCP connector and MCP tunnels**

Agent Skills (`/v1/skills`, or `/v1/messages` with `skills`), the MCP connector (`/v1/messages` with `mcp_servers`) and MCP tunnels (`/v1/tunnels`) on the Claude API are not eligible for HIPAA readiness. They are also ineligible for zero data retention, both Legacy ZDR and the beta Enterprise Frontier Safeguards ZDR. Anthropic retains skill data and MCP connector data according to its standard policy. MCP tunnels are a research preview.